**Questions and answers: BlockchainQuery for Solana and Sui**

*What is BlockchainQuery?*
It is a plugin in the Claude marketplace that lets Claude look up live blockchain data. Solana and Sui are two of the protocols it supports.

*Does it cost anything?*
No. The listing states that it is "Provided as a free public good by the Pocket Network Foundation."

*Does a user need credentials?*
None are required. Queries work without API keys or authentication, and the listing says plainly, "No API key required."

*Which tools are listed for Solana?*
Five carry the Solana prefix. Three have names for balances, blocks and transactions: `solana_get_balance`, `solana_get_block` and `solana_get_transaction`. The other two are `solana_get_account` and `solana_get_signatures`.

*Which tools are listed for Sui?*
Sui has two, `sui_get_balance` and `sui_get_object`.

*How do the two sets differ?*
They overlap only on balances, where `solana_get_balance` and `sui_get_balance` follow the same naming pattern. The Solana set adds account, block, transaction and signature tools with no Sui counterpart among the listed tools. In the other direction, the object tool `sui_get_object` has no Solana equivalent in the list. Every tool in both sets is built the same way, with the protocol name first, then `get`, then the kind of data.